An escape-room company runs its hint service in Go and its staff console in C#. Both let Claude call small functions, and the developer wants to print every message of an exchange as it goes by, so that he can watch which steps Claude takes.

The tool runner in each SDK (beta) handles the request/response cycle and can be looped over to get its messages. In C#, the runner itself is iterated asynchronously:

```csharp
await foreach (var message in runner)
{
    Console.WriteLine(message);
}
```

Go ranges over `runner.All(ctx)`, which yields a message and an error together, and the error is checked on every pass:

```go
for message, err := range runner.All(ctx) {
	if err != nil {
		log.Fatal(err)
	}
	fmt.Println(message)
}
```

Printing covers his need for now. For custom logging, human-in-the-loop approval or conditional execution, the manual loop is the recommended route instead of the tool runner.